**Controlling what the Claude API sends to your tracing backend**

A backend with small field limits needs less than the 8 MiB per span that the Claude API can send when no cap is set; the optional Maximum content size field of a Console telemetry destination lowers it. The choice between Metadata only and Full content is made in Content mode, and the SDK's `traces.content_mode` is a separate switch that must be set on its own. Scope is chosen under Workspaces, as All, selected, or all except. Authentication goes in Request headers, whose values can't be read back once saved. API spans are in beta.